**Q: `/steward` in Claude Code won't start and prints "entry 2 of 9 on your PATH is empty (a stray colon)". What do I change?**

A message about an entry `on your PATH` means that entry blocks the watch, Claude's ongoing work on your pull request. Take the entry out of `PATH`, or write it as a full path. Edit `PATH` in your shell's profile or Windows environment variables, and in any `env` block of your Claude Code settings that sets `PATH`.

On native Windows, also remove the line that adds the entry, such as `./node_modules/.bin`, from any hook, `~/.bashrc`, or `~/.bash_profile`.

Then quit Claude Code, start it again from a new terminal, and type `/steward`.